**The Admin role and the Linked status**

The Admin role is what lets a member of an operator's organization see link status on the User profiles page of the Claude Console. In Linked billing (Claude Platform OAuth, beta), a user profile whose customer has linked their Claude organization is displayed there as **Linked**. Members without the Admin role don't see that status, so the check has to be done by an Admin.